The `docs/` folder of the anthropics/claude-code-security-review repository documents custom scanning configuration for the Claude Code Security Reviewer. It covers two kinds of customization: custom scanning instructions and custom false positive filtering instructions. The GitHub Action has an optional input for each, `custom-security-scan-instructions` and `false-positive-filtering-instructions`, and both take the path to a text file.